A software company that makes a code-review assistant has moved one Claude Platform workspace to Enterprise Frontier Safeguards (EFS), which lets it bring its own storage and do its own review. The team lead has no spare staff this quarter and asks whether Anthropic's reviewers could keep examining flagged traffic in that workspace for now.

That combination isn't available. Anthropic Human Review, in which a small team of approved Anthropic reviewers looks at what automated safety monitoring finds, is always off in a workspace that uses EFS.

Automated safety monitoring still checks prompts and responses in the EFS workspace. The difference lies in who receives the result: the company's own team gets a Safety Case to review, in place of Anthropic's team. The lead therefore assigns colleagues to review Safety Cases for the workspace as part of running it under EFS.